Version 2.4.0 of the Anthropic Python SDK (anthropic-sdk-python), released on 2026-11-02, added GA methods for three areas: analytics, spend limits and RBAC. GA stands for generally available, and RBAC for role-based access control. The release also included types for the analytics `group_by` and for spend limit period filters.